**Match fields of a Claude Tag domain entry**

The `match` object selects the requests that a Bundle's domain entry allows or blocks in the Claude Tag API (beta, Claude Enterprise only). It accepts four lists: `hosts`, required for allow and block entries alike; `ports`, numbers from 1 to 65,535; `methods`; and `path_patterns`. The entry matches a request that fits at least one item in every list.

```json
{
  "match": {
    "hosts": ["example.com"],
    "ports": [443],
    "methods": ["GET", "HEAD"],
    "path_patterns": ["^/docs/"]
  },
  "action": {"type": "allow"}
}
```